# Worked example: adding context back to a bare Claude Code run

A developer starts with a one-off task in Claude Code's bare mode, the `--bare` option that skips auto-discovery to start faster:

```bash
claude --bare -p "Summarize README.md" --allowedTools "Read"
```

`ANTHROPIC_API_KEY` has to be set beforehand, because bare mode doesn't use the subscription login. Pre-approving Read lets the call finish with no permission prompt.

Next, the developer wants to use a shared directory, `../shared`, and adds `--add-dir ../shared`. Bare mode treats such a directory as a special case. Skills in its `.claude/skills/` folder load, while its `.claude/commands/` and `.claude/agents/` folders are still skipped.

One catch remains. From v2.1.286, bare mode sends prompts and tool results without system reminders, the extra notes Claude Code would otherwise add. Claude therefore doesn't receive the list of available skills, including those from `../shared`, and isn't notified if a file it edited earlier changes on disk.

For everything else, Claude begins with the Bash, file read, and file edit tools, and each kind of context has its own flag:

| Context | Flag |
| - | - |
| Custom agents | `--agents <file-or-json>` |
| MCP servers | `--mcp-config <file-or-json>` |
| A plugin | `--plugin-dir <path>`, `--plugin-url <url>` |
| Settings | `--settings <file-or-json>` |
| System prompt additions | `--append-system-prompt`, `--append-system-prompt-file` |

Since the agents folder in `../shared` is skipped, the developer supplies custom agents with `--agents`.